A paralegal starts signing in to the firm's document tool from Claude Desktop, and the connection never completes. The firm's administrator pulls `main.log` from the logs directory on her computer and sees a callback timeout.

For a managed MCP server, that entry has two possible causes. Either the user didn't finish signing in within the time allowed, or the authorization server rejected the redirect URI, the address where Claude Desktop receives the sign-in. Users have 30 minutes to finish in the browser, or 120 seconds before Claude Desktop 20.3155.0. A sign-in started from a test in the in-app configuration window has 120 seconds in every version.

The administrator checks the redirect URI registered with the identity provider, which by default should be `http://127.0.0.1:53280/callback`, and then has the paralegal sign in again.